Notes from a connector's builders are the first thing Claude loads when someone asks for help finding programs for a military or veteran family through that connector, and the person is able to ask Claude what the notes say. This arrangement is described in the Claude marketplace listing for the connector in question, Military and Veteran Family Assistant.